To point Claude at a tool that lives on an MCP (Model Context Protocol) server, an Agent Skill's instructions need to say two things: which server, and which tool inside it. The server goes first, a colon follows, and the tool comes last. The `create_issue` tool on the `GitHub` server is therefore written `GitHub:create_issue`, and the `bigquery_schema` tool on the `BigQuery` server becomes `BigQuery:bigquery_schema`. The general form, to be used every time, is `ServerName:tool_name`.